A week-by-week submission schedule is one follow-up that Claude can write from a grant options chart in a Claude.ai chat. Claude uses the deadlines already on the chart and calculates each start date backward from its submission date. An example request is: "Turn the next-90-days grants into a submission timeline. Work backwards from each deadline and tell me when to start each one."